Requests to the Claude API that ought to share a prefix sometimes never read anything from the prompt cache. The token counts confirm the break yet give no position for it: a read is possible only where an earlier request wrote a cache breakpoint, so reads simply collapse, often to zero. To find the exact point, compare the rendered bytes of two prompts or turn to cache diagnostics. The culprit is called a silent invalidator, and its symptom is `cache_read_input_tokens` equal to zero on each repeat.